**Q: Given a project ID, how do I find out what's attached to the project and who it's shared with? I'm using Anthropic's Compliance API.**

Two sub-paths of the project answer those questions separately:

```
GET /v1/compliance/apps/projects/{project_id}/attachments
GET /v1/compliance/apps/projects/{project_id}/collaborators
```

The `attachments` endpoint lists the files and documents attached to the project. The `collaborators` endpoint covers more than individual people: it lists the users, the groups and the organization-wide grants on the project. In both, `{project_id}` identifies the project you are asking about.